**The adoption path in SEP-1686**

SEP-1686, the Model Context Protocol (MCP) tasks proposal created 2025-10-20, laid out an incremental adoption path. Servers could add task support step by step, beginning with high-value request types, and partial support was allowed: tasks on some requests and not on others. Clients could use tasks opportunistically wherever a server supported them. Client updates and server updates required no coordination with each other. The proposal stands as a historical record, and the current MCP specification holds the authoritative requirements.